**`~/.claude/skills/` as a location for Claude Code plugins**

`~/.claude/skills/` is the directory where a person can place a shared plugin so that Claude Code loads it in every session, with no marketplace (a JSON catalog of plugins) involved. They move the plugin directory there, including its `.claude-plugin/plugin.json` file. From then on Claude Code loads the plugin at startup. The exception is when the person's administrator has blocked skills-directory plugins, in which case it does not load this way.